`ENABLE_TOOL_SEARCH` is the opt-in that turns tool search on for Claude Code users on Vertex AI. It matters there because Claude Code 2.1.119 disabled tool search by default on Vertex AI. The reason given for the new default was to avoid an error caused by an unsupported beta header. The change of default was stated for Vertex AI.